A publisher's platform team connects its manuscript search server to Claude Enterprise with an MCP tunnel on Docker Compose. The developer typed the server's address into the proxy config and wonders whether one entry is enough.

It takes two. Every route, a named mapping to an internal server, is listed in both config files. The proxy config, `config/mcp-proxy.yaml`, holds the name and the URL under `routes`:

```yaml
routes:
  search: http://10.0.12.7:9000
```

The tunnel client config, `config/tunnel-client.yaml`, repeats only the name under `servers`:

```yaml
servers:
  - name: search
```

Later the team sets up another install of the same tunnel. That install uses the same routes as the existing one, so `search` appears in both of its files too.